An invoice-export job on Fatima's Model Context Protocol (MCP) server pauses to ask the user for a date range. The user abandons the job, but a late answer arrives anyway, and her server uses it to carry on exporting.

SEP-1686 (Tasks, created 2025-10-20) covers cancelling at this point. A task tracks a request's execution, and `input_required` is its status while it waits for input. The requestor, the side that started the task, may send `notifications/cancelled` at any time during execution, including during `input_required`. When a task is cancelled in that status, the receiver should also disregard any pending responses to associated requests. Fatima's server should therefore move the task to `cancelled`, a terminal status, and drop the late date range.

SEP-1686 is kept as history of the experimental feature in the `2025-11-25` specification, and the draft specification shifts tasks to the `io.modelcontextprotocol/tasks` extension (SEP-2663).